An MCP client configured with `"command": "claude"` may fail to locate the executable when it tries to run Claude Code as an MCP server through `claude mcp serve`. Replace the bare name with the executable's full path, for example `"command": "/full/path/to/claude"`, and leave the arguments `mcp` and `serve` as they are. Running `which claude` in a shell on macOS or Linux shows that path. This change resolves errors such as `spawn claude ENOENT`.